**My teammate wants a number now and the eval round is still running. What can I tell them?**

The safest reply is that the score isn't ready yet. In a Claude eval hill-climb, a round's score is reported once every case has landed. A partial read can point in the wrong direction: what looks like a gain over baseline can turn into a loss when the rest of the batch finishes, and an apparent loss can reverse the same way. If you have to give a figure mid-run, flag it as `N/total`, meaning cases finished out of cases planned. With 30 of 50 cases complete, for example, attach `30/50` to the number so that nobody mistakes it for the round's final score.